The modernize-preflight command of the code-modernization plugin treats symlinked legacy code as a special case when it checks permission deny rules in Check 7. The folder `legacy/$system` may be a symlink to where the code really lives. In that case the `Edit` deny rule must also cover the link's real target, in this form:

```
Edit(//real/path/**)
```

The reason given is that a `legacy/` rule matches the link's path, not its target's.